**Q: I heard the Zoom plugin in Anthropic's knowledge-work-plugins repo has Windows SDK docs. Where are they, and how are they organized?**

The Zoom plugin, in the `partner-built` folder of Anthropic's knowledge-work-plugins GitHub repository, includes an API reference for the Zoom Video SDK for Windows. Inside the plugin, the file is `skills/video-sdk/windows/references/windows-reference.md`, and it credits https://marketplacefront.zoom.us/sdk/custom/windows/ as the origin of its content.

The reference describes the SDK as an API hierarchy five levels deep. Its advice for finding your way is to start from `IZoomVideoSDK`, the singleton entry point, and follow return types. For example, `getSessionInfo()` on that object returns an `IZoomVideoSDKSession*`, the session's `getMyself()` returns an `IZoomVideoSDKUser*`, and that user's `GetVideoCanvas()` returns an `IZoomVideoSDKCanvas*`.